A developer joins a wholesale distributor and inherits a pricing system that has no written explanation anywhere. The discount rules are scattered over many files, and she worries that moving the code will silently break one of them.

Anthropic's Code Modernization Playbook makes three claims about tools like Claude Code, an agentic coding tool, and each matches one of her concerns. It says these tools understand context across entire codebases, which bears on rules spread over many files. It says they preserve critical business logic during migrations, and business logic is what her discount rules are. Finally, it says they generate comprehensive documentation where none previously existed. The playbook lists these capabilities right after saying that such tools mark a paradigm shift in how organizations approach legacy system transformation.